# Code review: summarizing Promptfoo output in Python

This script comes from the July 2024 Claude Cookbook guide on retrieval augmented generation. It reads results from Promptfoo, an open source LLM evaluation toolkit, and ranks the providers, meaning the labeled models under test.

```python
import json
import numpy as np
import pandas as pd

with open("data/end_to_end_results.json") as f:
    data = json.load(f)

df = pd.DataFrame(data["results"]["results"])
df["provider"] = df["provider"].apply(lambda x: x["label"] if isinstance(x, dict) else x)
df["prompt"] = df["prompt"].apply(lambda x: x["label"] if isinstance(x, dict) else x)

def extract_score(x):
    if isinstance(x, dict) and "score" in x:
        return x["score"] * 100
    return np.nan

df["score"] = df["gradingResult"].apply(extract_score)

result = df.groupby(["provider", "prompt"])["score"].mean().unstack()
result = result.fillna(0)
result["Average"] = result.mean(axis=1)
best_provider = result["Average"].idxmax()
worst_provider = result["Average"].idxmin()
```

**Input file.** As checked in, `data/end_to_end_results.json` holds a recorded comparison of Claude 3 Haiku ("Haiku: T-0.0") and Claude 3.5 Sonnet ("3.5 Sonnet: T-0.0"). A new Promptfoo eval overwrites it with results for whichever models `promptfooconfig_end_to_end.yaml` lists, so copy it first if the recorded data matters to you.

**Nesting.** The doubled key is correct: the per-test rows live at `data["results"]["results"]`.

**Labels.** Both lambdas take `label` only from dicts and pass other values through unchanged.

**Scores.** Multiplying by 100 converts a score to a percentage. A `gradingResult` without a score yields `np.nan`.

**Aggregation.** Grouping and unstacking gives one row per provider and one column per prompt. `fillna(0)` runs before the row mean, so an empty provider and prompt cell counts as zero in `Average`. Finally, `idxmax()` and `idxmin()` on that column return the labels of the best and worst providers.